**`Mcp-Method` and `Mcp-Name` are compliance requirements**

`Mcp-Method` and `Mcp-Name`, the two standard HTTP headers of Model Context Protocol (MCP) proposal SEP-2243 (created 2026-02-04), are required for compliance with the MCP version in which they are introduced. The first mirrors the JSON-RPC `method` on all Streamable HTTP requests and notifications. The second mirrors `params.name` or `params.uri` on `tools/call`, `resources/read` and `prompts/get` requests. Because SEP-2243 is a historical record, the current specification and changelog state the authoritative rules.